At her previous employer, a chief of staff had Claude with two tiers of seats, each with some usage built into a flat price. Now setting up Claude for a consulting firm, she asks to buy the same arrangement.

What she remembers is a seat-based Claude Enterprise plan with Standard and Premium seats. These are legacy seat types and are no longer available for new Enterprise contracts. Only organizations provisioned with them before the transition to usage-based billing still have them, and those organizations move off them at their next contract renewal. Her firm's new contract will be usage-based and will use the single Enterprise seat. She should budget for two items: a seat fee per user, billed annually, and token usage billed separately at standard API rates.